Two clocks disagree in the logs of a ski resort's back-office sync job. After Claude refuses a request, one header points 23 seconds ahead and another says 25, and the developer has to pick one.

```http
HTTP/1.1 429 Too Many Requests
date: Tue, 21 Apr 2026 14:38:02 GMT
retry-after: 25
anthropic-ratelimit-requests-reset: 2026-04-21T14:38:25Z
```

On a 429 from Claude Platform's Compliance API, `retry-after` is the value to honor. It gives the seconds to wait before the next request and might include a small safety margin beyond `anthropic-ratelimit-requests-reset`, the time at which the rate-limit window resets. That margin explains the gap.

The job also needs a fallback, because an intermediary can strip `retry-after` from the response. In that case it uses exponential backoff: wait 1 second, then double the wait on each further 429, up to 60 seconds.